Users who would rather enter a two-step verification code themselves during a Claude browser task keep that choice. Any code that Claude finds is visible to Claude, and for that reason Anthropic's changelog of December 18, 2026 points out that typing one by hand is always an option. The choice is offered through a Type it instead button, which sits with Dismiss and Fill in on the verification code card showing the code Claude found.